"It costs the same per token, so is anything different?" asks a developer whose interactive-fiction game runs on Claude Sonnet 5.5 through the Messages API. The game rewrites old messages whenever a player renames a character, and it never says how hard the model should think.

The price per token is indeed unchanged on Claude Sonnet 5.6, but three things differ from Claude Sonnet 5.5. Thinking can't be disabled: Claude Sonnet 5.6 accepts only adaptive thinking, in which the model determines when and how much to think. Edits to earlier turns return errors by default, so when the game sends thinking blocks back, everything before them must stay unchanged. The default effort, the setting that controls how much the model thinks, drops from `high` to `medium`.

To keep the previous default level, the Python SDK request states it:

```python
output_config={"effort": "high"},
```